Three read scopes, `read:plugins`, `read:org_audit` and `read:compliance_org_data`, reach into members' personal marketplaces in a Claude Enterprise organization. A personal marketplace is a container of plugins owned by one member. Any one of the three can download those plugins' files through the Plugins API, even files that do not appear in claude.ai's admin settings. Such a download may be recorded in the Compliance API Activity Feed, though no record is guaranteed.